**How do I express "either a string or a number" for Claude structured outputs?**

*My `oneOf` field gets a 400. I switched to `anyOf` but left `"type": "string"` beside it, and it still fails.*

You hit two separate rules. Claude structured outputs rejects `oneOf` with a 400 error, and `anyOf` is the replacement. The `not` keyword is rejected too. Second, `anyOf` can't share a schema object with keywords such as `type` or `properties`. Move those into the branches. Annotations such as `title` and `description` may stay alongside it:

```json
{
  "description": "Order reference",
  "anyOf": [
    { "type": "string" },
    { "type": "number" }
  ]
}
```

Strict tools (`strict: true`) share these limits with JSON outputs, and some rules differ on Claude 5.5 and earlier models.